For a CSV file of events in a claude.ai organization, no API request is involved. An owner or a primary owner opens **Organization settings** in claude.ai, goes to the Data and privacy page, and downloads the file there. This overlaps with the Compliance API, Anthropic's programmatic interface for audit and governance, but the two are separate. The CSV feature is called the audit log export.